# A Conversation Between Colleagues About Claude Artifacts

Sam had asked Claude on his phone to summarize the quarter and was puzzled to get only a chat reply. Dana explained that artifacts, the outputs Claude shows in their own window, come from asking for the deliverable. "Summarize our Q3 results" names content. "Turn our Q3 results into a one-page doc for the leadership team" names a thing to make and says who it is for. Docs, she noted, need a paid plan with Claude Docs turned on, and on Team and Enterprise the admin must turn it on too.

She added that detail helps. Listing the features he wanted, describing the end user and waiting until the end of a conversation, when Claude already understands the problem, would all improve the result.

Sam asked whether he could do the whole job from the train. Only part of it, Dana said. On mobile he could ask for an artifact in any conversation and open it full screen in the Artifacts tab. Editing it directly, leaving comments and changing who it is shared with would have to wait for desktop or web.

His last question was whether this was the same as getting a Word file from Claude. It is not. Claude's file creation hands over downloadable Word documents, Excel spreadsheets, PowerPoint presentations and PDF files, meant to be opened in other apps. An artifact opens and updates right in Claude and is passed around by link. Since Sam wanted to keep refining the page in Claude and send colleagues a link, an artifact fit his need.